**Q: I found a standalone GitHub repo for the Claude Code Base Action. Is that where the code actually gets developed, or is it a copy of something else?**

It's a copy. The file `base-action/MIRROR_DISCLAIMER.md` in the anthropics/claude-code-action repository says the Claude Code Base Action repository is an automated mirror of the `base-action` directory from anthropics/claude-code-action. The disclaimer opens with the heading "⚠️ This is a Mirror Repository" and calls anthropics/claude-code-action the main repository.

For context, the Claude Code Base Action is the GitHub Action that lets you run Claude Code inside GitHub Actions workflows and build custom workflows on top of it. What you see in the standalone repository is reproduced automatically from that one directory of the main repository.